**Timeline of a GitHub-backed session in Claude Managed Agents**

Claude Managed Agents (beta, header `managed-agents-2026-04-01`) brings a GitHub repository into a session in stages, and knowing the order shows where each outcome appears.

*Stage 1: the agent is created.* Setup starts with an agent that declares the GitHub MCP server, which is the connection used for making pull requests.

*Stage 2: the session is requested.* The developer then creates a session and lists the repository in its `resources`, which mounts it into the session sandbox. A networking check applies here. If the environment is `limited` and the agent declares an MCP server whose host is absent from `allowed_hosts`, session creation fails with a 400 error. Listing the host satisfies the check. Setting `allow_mcp_servers` to `true` in the environment's networking switches the check off.

*Stage 3: the repository is cloned.* A missing token for a private repository shows up at this point. The session is created first, and the clone fails afterward, so a successful create call does not prove that a private repository arrived. The resource's `authorization_token` field supplies the GitHub token for cloning.

*Stage 4: skills are discovered.* Mounting a repository also loads whatever skills sit in its root `.claude/skills` directory. This discovery runs a single time per session and reads the repository state checked out at session start. A skill added to the repository after that moment is not discovered by the running session.

*Stage 5: later sessions.* GitHub repositories are cached. A future session that mounts the same repository starts faster as a result.